The `workflow_run.error` event in Claude Managed Agents (beta) covers two situations: an error in a workflow run, and an attempt to start a run that the server refused. It appears on the session's stream for agents with dynamic workflows on, and holds `error` and `workflow_run_id`. A run ending in error receives this event, carrying the same error, ahead of its `workflow_run.status_ended`. When no run was created, `workflow_run_id` is `null`, represented as `None` in Python, `nil` in Ruby, `Optional.empty()` in Java and `""` in Go.